**Q: Will I have to rewrite my response parsing when I call Claude through Microsoft Foundry? I track token usage from each reply.**

Your parsing can stay. Responses from Claude in Microsoft Foundry use the standard Claude API response format, and the `usage` object is part of it. With the Python SDK, you read a reply like this:

```python
import os
from anthropic import AnthropicFoundry

client = AnthropicFoundry(
    api_key=os.environ.get("ANTHROPIC_FOUNDRY_API_KEY"),
    resource="example-resource",
)

message = client.messages.create(
    model="claude-opus-5-6",
    max_tokens=1024,
    messages=[{"role": "user", "content": "Hello!"}],
)
print(message.content)
```

Here `example-resource` stands for your Foundry resource name, and `claude-opus-5-6` is the default deployment name of Claude Opus 5.6. For Foundry-specific details, look at the HTTP response headers, which carry the request identifiers `request-id` and `apim-request-id` that support asks for.